**Q: I turned on automatic prompt caching on the Claude API, so my long system prompt is cached once and shared by all my conversations, right?**

Not quite. Automatic prompt caching only amortizes the prefix within one conversation. The Claude Cookbook's cost-optimization guide (August 9, 2026) ran into this with a claims agent whose system prompt held a long manual: each new claim wrote that manual to the cache again on its first turn. The fix is an explicit cache breakpoint on the system block, which lets each later conversation read the shared prefix instead of rewriting it. With the Python SDK:

```python
# Automatic caching: top-level parameter
cache_control={"type": "ephemeral"}

# Explicit breakpoint: on the system block
system=[{"type": "text", "text": SYSTEM_PROMPT,
         "cache_control": {"type": "ephemeral"}}]
```